A tour-bus operator pays its inference provider a different rate for one model than the server assumes. The developer of its itinerary agent has been scaling every spending cap by hand to compensate.

Correcting the price removes that arithmetic. A self-hosted Claude Managed Agents server computes a session's cost for session budgets from `pricing.models`, a map of model ID to `input` and `output` prices in US dollars per million tokens. It can be set only in the settings file, and each price goes in quotes:

```yaml
pricing:
  models:
    acme-sonnet:
      input: "3"
      output: "15"
```

The defaults are Anthropic's list prices as of the server's release, and models omitted from the map keep them, so only the differing model needs an entry. The units differ between the two features: these prices are in dollars, while a budget's amount is in cents (`"500"` is $5).